Section order, risk scoring format and stakeholder framing for an AI impact assessment (AIA) are settings that a team can store in Anthropic's AI Governance plugin, under impact assessment house style. Playbook positions on training-on-data, liability, model-change notice and other vendor terms have their own place, called vendor AI governance. Both belong to the practice profile of `ai-governance-legal` in the claude-for-legal repository.